A promptable offering is a product built on Claude in which people outside the company prompt the model and get open-ended responses. The term matters when applying for Enterprise Frontier Safeguards (EFS), which is in beta. Having outside users doesn't stop a company from applying: the application covers internal use, and coverage of the product depends on whether it is a promptable offering.